For long-horizon coding, the Claude API's effort setting (`output_config.effort`, which scales thinking and tool-call depth on models that expose it) is a real tradeoff in both directions. Anthropic's published runs lost single-digit points of pass rate with each step down and gained a substantially lower cost per task. At the top of the range, the highest settings multiplied the cost by a large factor and improved results only a little. The exact curve varies by model.